**Which Agent SDK versions record a custom prompt by default**

For a session's `append` text or custom system prompt to be captured on the first request and reused until compaction with no extra setting, a Claude Agent SDK app needs a recent enough release. Python apps need Agent SDK v0.2.153 or newer, and TypeScript apps need v0.3.265 or newer. Those releases bundle the Claude Code version that this default recording depends on, which is v2.1.265 or later.